The harness of a coding agent, meaning the code that runs the model's tools and assembles its messages, decides whether delegation blocks. When Claude Fable 5.1 acts as the lead agent and hands pieces of work to subagents, the harness should leave the lead free to proceed instead of halting it until each subagent finishes. The lead may still choose to wait, and Claude Fable 5.1 often does, but the pause should not be imposed on it for every delegated task.